**Worked example: adding an agenda and a weekly request to an MCP server**

A company's MCP server has two tools that Claude can call: `find_available_rooms` lists the rooms available at a given time, and `book_room` books one. The developers want to serve two more needs.

**The workshop.** A staff member wants a room for every session of the spring workshop. A tool that searches agendas would leave Claude working out which agenda she means, and she already knows. Choosing it from a menu is also quicker than describing or pasting it. The developers therefore add each agenda as a resource, which is data a person can attach. They write a function in the server's code that returns the agenda's current text, so the session times are the latest ones whenever it's attached. In Claude Code she types `@`, picks the agenda, and writes, "Book a room for each session." Claude Code adds the agenda's contents to her message, and Claude reads the times and books the rooms.

**The weekly meeting.** One team keeps retyping "Book a room for our team meeting next Monday at 10 a.m." A frequently sent message suits a prompt, which is a saved message, because picking it means no detail is left out. Again the developers write a function, this time one that returns the message. A prompt can include blanks for short values such as a date. A team member types `/` in Claude Code and selects the prompt from the commands, and Claude Code adds the message to the conversation. Claude then calls `find_available_rooms` and `book_room`.